Once `server.config` is edited in your values file, a self-hosted Claude Managed Agents deployment on Kubernetes still has to receive the change, restart, and be checked. For the first step, stand in the top directory of the archive for the release you have installed and run `helm upgrade cma-server kubernetes/server/chart --namespace cma-server --wait`, passing all current values files and `--set` values so that Helm doesn't drop one. Restart with `kubectl -n cma-server rollout restart deployment -l anthropic.com/role=server`. Verify with `kubectl -n cma-server rollout status deployment -l anthropic.com/role=server --timeout=5m`.